Should "Capital of France" count as a hit for "capital of France"? The developer of a crossword-publishing tool, where Claude revises clue files, is deciding how loosely to compare text, and also what to do when one clue has been used in two spots.

Claude's text editor tool (`str_replace_based_edit_tool`) settles the first question: its `str_replace` command requires an exact match for the text being replaced, so a different capital letter is different text. The second question falls to the application, which executes the command in its own environment. It should make sure the old text, sent as `old_str`, occurs exactly once, or else return an appropriate error message. A single match gets replaced. Zero matches or several produce a `tool_result` with `"is_error": true` and a description of the problem. Insisting on one location avoids unintended edits elsewhere in the clue file.